"Building with Claude Managed Agents and Asana AI Teammates" is a session from Code with Claude in San Francisco, listed on claude.com with a recording to watch. Its description makes an argument about how organizations use AI: it says that most of the AI value in an organization is locked in isolated experiments, and that this situation is not the "Agentic Enterprise" that has been promised. The description then claims that AI can help people ideate, orchestrate and complete the work, and that its role need not stop at support.